Anyone checking which terms apply when Claude creates, modifies, or inspects CAD geometry in Fusion should read the Autodesk Terms of Use. The Claude marketplace listing states: "Your use of this connector is subject to the Autodesk Terms of Use." The connector it refers to is Autodesk Fusion, which uses the Fusion MCP server to connect Claude to a live Fusion session.